Agentic coding tools, as Anthropic's article "How to scale agentic coding across your engineering organization" describes them, differ from basic code completion in two respects: they understand broader context, and they handle multi-step tasks. The article adds that such tools can plan approaches and work through implementation details with less hand-holding than earlier AI coding assistants required. Claude Code is Anthropic's own tool of this kind.